**Q: Do I need to opt in to get resumption tokens from the Claude API, or is this generally available now?**

You need to opt in. Resumable Messages, which lets one assistant turn pause and continue in a later request, is in beta on select models. Each request carries the beta header `resumption-2026-10-08` and the body field `"resumption": {"type": "enabled"}`.

On the Claude API, support covers Claude Opus 4.8 and Claude 5 and later models, such as Claude Opus 5.6, Claude Sonnet 5.5 and Claude Haiku 5.5. A cloud platform might support fewer models than the Claude API does. If you deploy through a cloud provider, check that platform's own model list instead of assuming that it matches the Claude API.